Checking attachments and starting the agent happen on different schedules in Claude Managed Agents (beta). Attachments, called resources, are resolved immediately, so an invalid `file_id` or a GitHub repository that cannot be reached is reported before any run is under way. The sandbox and the work itself are not triggered by that same step alone. The step in question is session creation.